Subtitle files for a two-hour film are long. A developer whose translation service has Claude Opus 5.6 save them through a tool wants the lines to appear while they are being written, not all at once. Her Python code runs its own tool-use loop on the Claude API with `client.messages.stream(...)`.

Eager input streaming covers this. Setting `"eager_input_streaming": True` on a user-defined tool, next to `name`, `description` and `input_schema`, makes large inputs stream as they are generated:

```python
tools = [{
    "name": "write_file",
    "description": "Save translated subtitles to a file",
    "eager_input_streaming": True,
    "input_schema": {
        "type": "object",
        "properties": {"path": {"type": "string"}, "contents": {"type": "string"}},
        "required": ["path", "contents"],
    },
}]
```

The flag moves a duty onto her. With eager streaming the server no longer validates the tool input, so her application has to check the parsed arguments itself before it runs the tool.